`always_allow` is the default permission for a custom tool created through the API in Claude Managed Agents (beta). The setting matters for async tools clients, which run slow custom tools in the background. A client that starts a tool as soon as its `agent.custom_tool_use` event arrives, with no check of the call's permission outcome, should be used only with tools on `always_allow`.